"Tools Not Available" is a troubleshooting checklist in tool-usage.md, part of the plugin-dev toolkit's mcp-integration skill in anthropics/claude-plugins-official. It covers the case where a Claude Code plugin cannot use tools from a Model Context Protocol (MCP) server. The checklist has four items: check that the MCP server is configured correctly, check that the server is connected, check that tool names match exactly because they are case-sensitive, and restart Claude Code after configuration changes. The connection is checked with this command:

```bash
/mcp
```